**Format the number, wrap the text, return `nil`**

Three steps get an integer result from Go code to Claude under the beta tool runner, the Claude Go SDK helper that runs tool handlers automatically. First the number becomes a string. Next the string is placed in a text block. Finally the handler returns that block with a `nil` error, assigned to the `OfText` field of `anthropic.BetaToolResultBlockParamContentUnion`.

```go
sum := fmt.Sprintf("%d", input.A+input.B)
return anthropic.BetaToolResultBlockParamContentUnion{
	OfText: &anthropic.BetaTextBlockParam{Text: sum},
}, nil
```